**Q: I administer Claude Code on Google Cloud's Agent Platform and don't want developers nudged off our pinned model versions. Which pins avoid the update prompt?**

Normally, Claude Code on Agent Platform (formerly Vertex AI) offers at startup to update an older pin when your project can invoke the newer version. It stays silent for these pins:

* A pin in the `env` block of managed settings.
* On v2.1.354 or later, a pin in the `env` block of project settings, local settings, or settings passed with `--settings`.
* On v2.1.354 or later, a pin whose `VERTEX_REGION_CLAUDE_*` variable (the per-model region override) names a region other than `global`, your default region, or the newer version's region.

The last two exemptions need v2.1.354 or later, so check which Claude Code version your developers run.